**Q: I thought a fallback to another Claude model meant giving up streaming. Is that right for the Python SDK middleware?**

Streaming works. Client-side fallback, the beta middleware that retries refused Messages API requests, adds the fallback model's events to the stream you already have open. Stream normally, then read the serving model from the final message:

```python
from anthropic import Anthropic, BetaFallbackState, BetaRefusalFallbackMiddleware

client = Anthropic(
    middleware=[BetaRefusalFallbackMiddleware([{"model": "claude-opus-4-8"}])],
)
state = BetaFallbackState()

with (
    state,
    client.beta.messages.stream(
        model="claude-opus-5-5",
        max_tokens=1024,
        messages=[{"role": "user", "content": "How do I prevent buffer overflows in C?"}],
    ) as stream,
):
    for text in stream.text_stream:
        print(text, end="", flush=True)
    response = stream.get_final_message()
print("\nServed by", response.model)
```

Here `state` is the per-conversation object that records which model took over. Some refusals aren't retried in a stream, so check the stop reason as well.